**Q: Aren't Claude Code's extensions all the same thing, just extra instructions loaded when a session starts?**

They aren't. Extensions in Claude Code plug into different parts of the agentic loop, and they span three kinds of behavior. Some are always-on context that Claude sees in every session, as CLAUDE.md is with your project conventions. Others are on-demand capabilities that either you or Claude can invoke: you can call a skill with a command like `/deploy`, or Claude can load one automatically when it is relevant. The third kind is background automation that runs on specific events, such as a hook that runs ESLint after every file edit.